An editing tool for novelists sends a full manuscript in the system message and has just started marking it for reuse. The developer runs one test call, sees zero cached reads in the usage numbers and suspects the change did nothing.

Those numbers are what Claude API prompt caching reports on a first request. With `"cache_control": {"type": "ephemeral"}` on the last system block, nothing exists to be read yet, so the call writes the cache. The `usage` object breaks down this way:

- `input_tokens` counts only the user message.
- `cache_creation_input_tokens` counts the entire system message, manuscript included.
- `cache_read_input_tokens` is 0.

In the Python SDK, `print(response.usage.model_dump_json())` displays these fields. The field to check in this first call is `cache_creation_input_tokens`. Reads appear on subsequent requests sent within the cache lifetime, which is 5 minutes by default.